A junior equity analyst notices that his company summary shows three years of financials, yet the saved data covers four. He suspects a wasted query. The extra year is deliberate in the S&P Global tear-sheet skill, a Word-profile generator in the partner-built plugin in anthropics/financial-services. The skill tells Claude to always pull 4 fiscal years of financial data even though only 3 years are displayed.

The reason is arithmetic. Year-over-year (YoY) revenue growth compares a year with the one before it, so the first displayed year needs a prior year to compare against. The fourth, earliest year supplies that figure and stays off the page. Without it, the growth rate for the earliest displayed year would read "N/A", which the skill says "looks like missing data, not a design choice."